**`otlpEndpoint`**

`otlpEndpoint` in Claude Desktop on third-party (3P) holds the base address of the organization's OTLP/HTTP receiver, the part of the collector that accepts the OpenTelemetry protocol over HTTP:

```json
{
  "otlpEndpoint": "https://otel-collector.example.com:4318"
}
```

The app appends the request paths itself: `/v1/logs`, `/v1/metrics`, and, when traces are enabled, `/v1/traces`. Enter the address without those suffixes. A path prefix, as in `https://observability.example.com/otlp`, is kept.